**Stopping a submitted answer from reaching an MCP server**

A user has already filled in and accepted an MCP server's request for input, but a check in a hook finds the answer should not be sent. Claude Code lets the hook block it, so that the server sees a plain `decline` with none of the submitted values. This is done on the `ElicitationResult` event by exiting 0 with the `decline` action printed:

```json
{"hookSpecificOutput": {"hookEventName": "ElicitationResult", "action": "decline"}}
```